A developer weighing raw HTTP against a library for the Claude API can list what the library would supply: authentication, request formatting, built-in retries, error handling, streaming support, request timeouts, connection management and type-safe handling of requests and responses. Header management is automatic too, apart from `anthropic-workspace-id`, which the developer passes when a Developer API key is scoped to the organization. Anthropic provides all of this in its official client SDKs.